A developer at a sheet-music shop sent Claude a large set of practice-tip prompts as one job, and the last step of her C# program refuses to compile. She guessed that the call for fetching answers would be `client.Messages.Batches.Results(...)`.

That method does not exist in the Anthropic C# SDK. For the Message Batches API, which accepts many message requests together as one batch, the results method is named `ResultsStreaming`. It takes the batch's `ID`:

```csharp
await foreach (var item in client.Messages.Batches.ResultsStreaming(batch.ID))
{
    Console.WriteLine(item.CustomID);
}
```

Here `client` is an `AnthropicClient`, and `batch` is the object returned when the batch was created or retrieved. After fixing the name, she has a second thing to check. The items can arrive in any order, so the third result is not necessarily the tip for her third piece. Each item's `CustomID`, the label she assigned to the request, tells her which piece it belongs to.